**Cargo commands and `main` signatures for two kinds of Claude programs in Rust**

Two starter programs for the Anthropic Rust SDK share a base and differ in their extras. The SDK, published as the `anthropic` crate, gives Rust code async, fully typed access to the Claude API.

**The shared base** is a toolchain at Rust 1.94.1 or newer (the SDK's published samples assume the latest stable version), plus the crate and the Tokio runtime:

```bash
cargo add anthropic
cargo add tokio --features macros,rt-multi-thread
```

**Program one calls Claude directly.** Nothing more is installed. Its entry point carries `#[tokio::main]` and uses the SDK's own result type, and each fallible step ends in `?`. With `params` standing for a built `MessageCreateParams`:

```rust
#[tokio::main]
async fn main() -> anthropic::Result<()> {
    let client = Client::from_env()?;
    // build params here
    let message = client.messages().create(params).await?;
    println!("{}", message.text());
    Ok(())
}
```

**Program two obtains tokens for a gateway.** It adds two crates with `cargo add anyhow oauth2`, and its `main` returns `anyhow::Result<()>`. The `oauth2` crate performs a client-credentials exchange against a token endpoint, over an HTTP client that refuses redirects so that the client secret never travels on to a different address:

```rust
let token_url = TokenUrl::new("https://auth.example.com/oauth/token".into())?;
let http = reqwest::Client::builder()
    .redirect(redirect::Policy::none())
    .build()?;
```

In this program `reqwest` and `redirect` are imported through `oauth2`, as `reqwest::{self, redirect}`.

**Upgrades affect both programs.** Because the Rust SDK is a beta, a minor version bump below 1.0 may break existing code, so rebuild and retest after updating `anthropic`.